**Where may the Agent Proxy's identity deploy code?**

*To keep things simple, our self-hosted Agent Proxy lives in the same AWS account where sessions would deploy. Can its identity have deploy rights there?*

No. The proxy's cloud identity, which sessions act as when they use an `aws_credentials` or `gcp_access_token` entry, must not be able to manage VMs or deploy or run code in an AWS account or Google Cloud project that has any of these:

- The proxy
- The proxy's identity
- The proxy's secrets
- A runner
- The orchestrator

Your account has the proxy, so it's ruled out. For other accounts or projects, apply the AWS permission limits or Google Cloud role limits before you add hosts for services like EC2, Lambda, ECS, or Compute Engine to the entry's `allowed_hosts`.